Hana's plugin script is supposed to run whenever Claude Code writes a file, but she cannot tell whether it fired or whether its output was well formed. The script is a hook, an automation that runs in response to a Claude Code event.

The hook-development skill in Anthropic's plugin-dev toolkit recommends two tools. For detailed logs during testing, it says to start Claude Code in debug mode:

```bash
claude --debug
```

There Hana can look for hook registration, execution logs, input/output JSON and timing information. For validating the hook's JSON output, the skill recommends `jq`:

```bash
output=$(./your-hook.sh < test-input.json)
echo "$output" | jq .
```

The debug logs let her check that the hook was registered and ran, while `jq` lets her check that it printed valid JSON.